**Did solo Claude Opus 5.5 and the subagent setups play by the same rules for what counted as a failed coding attempt?**

Mostly, with one asymmetry. In Anthropic's 134-task benchmark on Claude Managed Agents, an attempt failed if a safety check stopped it, if the platform's safeguard refused a turn, or if the evaluation voided it because it could not confirm that its safety checks saw every step. Voiding hit only the configurations with Claude Haiku 5.5 subagents: 72 of 2,010 attempts with the delegation prompt, 57 of those in one run. The asymmetry concerns the three-hour limit. A subagent attempt cut off there counted as a failure, while the single Claude Opus 5.5 solo attempt at `medium` that was cut has no result and was left out.